A logistics company runs Claude in Slack for its dispatch and billing teams. Over a month, the IT lead finds Claude answering in a carpool channel and a fantasy football channel that nobody reviewed. The cause is simple: any member can invite Claude to a public Slack channel.

Removing Claude after each invitation never ends. Claude Tag settings, which control whether Claude is on in Slack and how it behaves, support an allowlist pattern with two halves. First, turn Claude on explicitly in each approved channel by storing `enabled` as `true` there. Second, turn Claude off by default, so every channel without its own approval inherits the off state.

The per-channel half can be scripted with the Claude Tag API, a beta (header `experimental-claude-tag-2026-10-21`) that is available to Claude Enterprise organizations only. An organization owner changes the default in claude.ai.